Salesforce in Claude is a plugin that Anthropic announced as new in an article dated Dec 15, 2026, titled "Bringing Salesforce into Claude" and listed among its enterprise announcements. The plugin is aimed at sellers. With it, they can research companies, prep for calls, review pipeline and draft CRM updates.